**My plugin is missing. Where do I find out why?**

*New to this, so bear with me. I passed a plugin to the Claude Agent SDK, printed the loaded plugins at startup, and mine isn't among them. Is there anywhere that tells me what went wrong, or do I just guess?*

You don't have to guess. The list you printed is the `plugins` list of the init message, which is the system message with subtype `init`. That same message has a `plugin_errors` field, and it holds the reason a plugin didn't load. Look there before anything else.

After reading `plugin_errors`, go through the usual causes: whether the path targets the plugin's root directory, whether `plugin.json` (if you have one) is valid JSON, whether the directory is readable, and whether it exists at all.